**Q: I'd rather not spend money on test calls yet. Any way to learn whether live traffic hits the preserved-thinking error?**

Yes, look at responses you already receive. Preserved thinking is the Claude API check, on models such as Claude Opus 5.5 and Claude Fable 5.1, that replayed `thinking` blocks match their original system prompt, tools and messages. It leaves two kinds of trace.

One is 400s from this check on some requests. The other appears on requests sent with the `thinking-binding-controls-2026-08-01` beta header alone, without `prefix_mismatch_behavior`: when no error came back, the response lists one `thinking_mismatch_allowed` entry for each block that failed. The Message Batches API returns 200 either way, so its status code won't separate the cases.